For trimming a video held in a MegaScenes library, applying cuts, transitions and effects, and saving the outcome as a finished MP4, the Claude marketplace lists a plugin that presents itself as a clip editing studio. On generative media, its listing states: "No generative media model in the initial renderer." The plugin that carries this description is named Video Editor AI.